An IT administrator at a logistics firm on the Team plan hears from the operations staff that their Claude project is getting close to full with route guides and carrier handbooks. She opens the settings and hunts for a switch that would give the project more room, then drafts a ticket asking how to turn it on.

No such step exists, because retrieval augmented generation (RAG) for projects activates by itself. When a project's knowledge approaches or exceeds the context window limit, Claude enables RAG automatically, with no setup or configuration. RAG lets Claude search the uploaded documents for relevant material instead of loading everything at once. To confirm the change, the administrator can look at the project, where a visual indicator shows that it is RAG-enabled. The feature is available on Pro, Max, Ultra, Team, and Enterprise plans.